Ticket sales for a concert platform spike in minutes, and its seat-finder assistant runs on Claude Fable 5 under a capacity commitment the company made with Anthropic. An engineer planning the upgrade to Claude Fable 5.2 assumes the commitment will simply follow the new model ID.

That assumption is wrong. The commitment is for Priority Tier, which supports Claude Fable 5 and does not support Claude Fable 5.2. An organization that holds a Priority Tier commitment and migrates from `claude-fable-5` to `claude-fable-5-2` has to plan capacity for the new model separately.

One input to that plan is the rate limit. Claude Fable 5.2 has a limit of its own, apart from the one Claude Fable 5.1 and Claude Fable 5 share, so the engineer should check it before moving production traffic.